**Our open-source repo has a Claude Code task that fires when a PR gets labeled. I'm a maintainer with write access and I added the label myself, so that should be enough to start it, right?**

Not on a public repository. There, a pull request event starts a session for a Claude Code cloud scheduled task (formerly a routine, in research preview) only when two people have write access to the repository: the pull request's author, and whoever caused the event, for example by adding a label.

You satisfy the second condition, but if the author lacks write access the event is skipped. The reverse holds too: an author with write access isn't sufficient if someone without it caused the event. Skipped events of this kind don't appear under the task's **History**.